To get repeatable runs, an automation engineer starts Claude Code with `--setting-sources` and leaves out his user settings. A sandboxed command then prints the real value of a token that normally appears as a placeholder.

Excluding a settings source changes which of its `sandbox.credentials` entries, the rules protecting credential files and variables from sandboxed commands, stay in force. When user settings are excluded, `deny` entries still apply, so those files stay hidden and those variables stay removed. File masks become read blocks. Variable masks are dropped, so commands see the real value, and his token was protected by exactly that kind of `mask` entry. When project or local settings are excluded, none of their entries apply.

He can stop excluding user settings. Alternatively, he can change the token's user-level entry to `deny`, which survives the exclusion but removes the variable from the commands' environment.